# Ctrl+V and Cmd+V in Claude Code on a Mac

Ctrl+V is the shortcut that pastes an image from the clipboard into the Claude Code prompt on a Mac. Cmd+V does something else: it pastes text. Anyone who copies a screenshot of an error dialog, a UI mockup, or a whiteboard photo should press Ctrl+V in the terminal. Dragging the image into the terminal works as well.